A web search call with no results yet is expected in one situation on the Claude Messages API. If a single group of parallel tool calls contains both web search and one of your own client tools, the API holds off on the search. Your application sends back the client tool results, and the search then runs in the request that carries them. The response that asks for those results ends with the stop reason `tool_use`, not `pause_turn`.